**As I understand it, making a skill for Claude means sitting down and writing out all the instructions in advance. I find that hard. Is it the only route?**

No, there are two routes. A skill is a set of written instructions that Claude opens when a job matches it, and giving Claude those instructions upfront is one way to make it. The other way starts with the work. Do the task yourself first, then ask Claude to create a skill that outlines the workflow you just went through, so you don't have to do it all again next time. For example, you can rewrite a clumsy paragraph yourself, have Claude work out the rules you followed, and turn them into an editing skill.